After finishing an anime series, a fan goes looking for the comic it came from and finds no official English edition. He asks a friend why so much is missing.

Anthropic's case study of the manga startup Orange gives the background. It says the manga industry faces a massive translation bottleneck: only 2% of Japanese manga gets officially translated, while demand grows with anime's rising popularity. The study traces the difficulty to the form itself. Manga combines cultural context, visuals, text and specialized expressions, and that mix makes translation both challenging and time-consuming. This is the problem Orange set out to address by using Claude to automate complex translation tasks for English digital editions.